**Q: We retried the deploy, it went through, and we changed nothing else. So I can mark the incident resolved, yes?**

Not under the On-Call Kit's guidance. Its deploy-rollout triage reference, a fictional worked example in anthropics/oncall-kit, says that when "retry the deploy" fixed it and nothing else changed, you usually have a race or a dependency blip, not a fix, and it will be back. Log the incident as unresolved in `lessons.md`, the file whose entries later graduate into triage references, and note the retry there. In the reference's words, "a retry that works is evidence, not resolution."